**Three shapes of unusable output, each with a charge**

Empty `content`, JSON that breaks off midway, and no JSON at all are all possible when Claude API structured output fails to satisfy its schema. A developer accounting for cost should count these responses, since they are billed. Models later than Claude 5.5 can label them with the stop reason `schema_enforcement_failed`. This describes the standard result. Amazon Bedrock, message threads, batch results and OpenAI SDK compatibility alter what comes back.